**Old memory dumps still sitting on a Windows PC**

Samira, a desktop support technician, is preparing a Windows workstation for its next user. Claude Desktop on third-party (3P) froze on it a few times last month. She has already cleared the app's own crash folders and wonders whether anything from those freezes remains elsewhere.

Something might. Windows Error Reporting can make its own dump of the app's memory when Claude Desktop stops responding or crashes, and such a dump can hold conversation text or a credential. Windows can keep earlier dumps on the device, for example in this folder:

```text
%ProgramData%\Microsoft\Windows\WER\ReportQueue
```

Samira opens that folder and deletes the subfolders that have `Claude` or `claude.exe` in their names. The path is one example of where Windows keeps dumps, so she doesn't treat it as the only possible location.